monday, the AI workspace in the Claude Marketplace, lets users build an AI workflow from a simple description. The user also decides at which points people step in. monday's listing presents this capability under the heading "Automate any process, end to end" and says that choosing where people step in lets a customer scale with full control.